**`memories.update()`: content, path, or both**

`client.beta.memory_stores.memories.update()` is the Python SDK method for modifying a memory in a Claude Managed Agents memory store (beta; memory that persists across sessions). It identifies the memory by ID and maps to `POST /v1/memory_stores/{memory_store_id}/memories/{memory_id}`. Passing `content` changes the text, passing `path` renames the memory, and one call can carry both. This example performs a rename only, with `mem` and `store` as existing objects:

```python
client.beta.memory_stores.memories.update(
    mem.id,
    memory_store_id=store.id,
    path="/archive/2026_q1_formatting.md",
)
```